**Tables in Claude for Manufacturing artifacts**

Tables in the Claude for Manufacturing artifact style guide follow three rules. Rows are separated by hairline dividers, with no heavy grid. Numbers and identifiers are right-aligned and set in `--font-mono`, the monospace font token. The table itself is wrapped in `.table-scroll`, as in the guide's freshness banner markup:

```html
<div class="table-scroll">
  <table>
    <thead><tr><th>Source</th><th>Last refreshed</th><th>Covers</th><th>Status</th></tr></thead>
  </table>
</div>
```